**My understanding is that Notra just reports which competitors AI assistants cite and then stops there. Correct?**

No, the workflow that Notra's Claude Marketplace listing describes continues past reporting. It begins with creating buyer personas. Next you test the conversations those personas have with AI assistants, and from those you see who gets cited instead of your brand. The last stage is where it moves from observing to acting: you produce content and suggest backlinks to change the outcome. Seeing who is cited in your place is therefore the third step in the listing's sequence, and the content and backlink work follows it.